Priya has built a support bot that searches her company's help articles and passes the matches to Claude. Her manager wants to know whether her accuracy numbers are reasonable, and she has nothing to compare them with.

The Claude Cookbook's Retrieval Augmented Generation (RAG) guide, published July 2, 2024, offers one recorded reference point. Its Level 2 pipeline, called summary indexing, was evaluated on 100 questions with Claude 3 Haiku generating answers and Claude 3.5 Sonnet judging them:

```
Average Precision: 0.4533
Average Recall: 0.7142
Average MRR: 0.7733
Average F1: 0.5546
End-to-End Accuracy: 0.7900
```

MRR stands for Mean Reciprocal Rank. The guide's basic pipeline scored 0.66 recall and 71% end-to-end accuracy. Priya should not treat these figures as targets, because the run used the Claude Documentation as its knowledge base, and absolute values are expected to differ when the evaluation is re-run on current models.